A graduate student normalized his expression matrix early in the pipeline, as he always does before plotting. When he hands the same dataset to a deep-learning model for single-cell data, it stops with "X should contain integers".

The scvi-tools troubleshooting guide in Anthropic's bio-research plugin traces this error, and the error "layer not found", to one cause: scvi-tools requires raw integer counts, not normalized data. The likely problem is normalized values sitting in `X`, the main matrix of the AnnData object `adata`. The quick fix is to point setup at a layer that holds counts by passing `layer="counts"`:

```python
adata.layers["counts"] = adata.X.copy()
scvi.model.SCVI.setup_anndata(adata, layer="counts")
```

The first line copies `X` into a layer named `counts`, so `X` must hold raw counts at that moment. Because his `X` is normalized, he needs to recover the raw counts first.